**Reference card: memory, sharing and remote sessions in Claude Code 2.1.348**

**`MEMORY.md`** is the file used by auto memory. From Claude Code 2.1.348 on, Claude no longer receives it as a set of instructions that it must follow exactly.

**`CLAUDE.md`** is where Anthropic's changelog says strict rules should go. Anyone who kept a firm rule in `MEMORY.md` should move it here.

**`/memory`** arrived in Claude Code on the web for some cloud sessions. It shows the `CLAUDE.md` files that the session loaded, which makes it a way to check whether the file holding those rules was picked up.

**Copy conversation** is a button added to some cloud and Remote Control sessions in Claude Code on the web. It is offered when copying a long conversation misses some messages.

**The Artifact tool** publishes pages and files of up to 23 MiB in this version. The old ceilings were split by type: pages and text files stopped at 16 MiB, and other files at 15 MiB.

**Remote Control in VS Code** now turns off in open chats when you sign out. Once you're signed in again, run `/remote-control` to restore it.

**`.credentials.json`** matters when a container mounts it. Signing out inside such a container also signs out the host machine and erases the plugin secrets that the host had saved.